Value-aligned, leading, actionable and understandable are four qualities wanted in the one number that best expresses what a product gives its users. Such a number shifts as users gain more value, foreshadows long-term results like retention and revenue, responds to the product team's efforts, and makes sense, in meaning and importance, to the whole company. The metrics-review skill of Anthropic's Product Management plugin calls it the North Star metric.